Is there still time to plan a move off `claude-sonnet-5`? The model remains available, and it will not be retired before June 30, 2027, a year after its June 30, 2026 release. Migration is nonetheless worth considering, with Claude Sonnet 5.6 as the current Sonnet model to move to. Claude Platform labels this situation for Claude Sonnet 5 with the status Active (legacy).